**Checking invoices or paying for an order: which Stripe option fits**

To have Claude look through a Stripe account for unpaid invoices, or otherwise work in that account, a person uses the Stripe connector. To have Claude Duet pay for something, such as printer ink, the person uses Link, Stripe's digital wallet. Connecting one doesn't connect the other, and neither depends on the other being set up. The wallet works only in Claude Duet (a research preview on Pro and Max plans in the US) and requires a US payment method.